Suppose an agent in a Claude Managed Agents session calls a custom tool that runs a test suite, and the PHP application has finished running it. The request arrived as an `agent.custom_tool_use` event, stored here in `$event`, and the outcome has to go back to the session tied to that event's ID. The application reports it through the beta `events->send()` method, using an event whose type is `user.custom_tool_result`.

```php
$client->beta->sessions->events->send($session->id, events: [[
    'type' => 'user.custom_tool_result',
    'customToolUseID' => $event->id,
    'content' => [['type' => 'text', 'text' => 'All 42 tests passed.']],
]]);
```